Deploying too early can waste a Claude Desktop rollout to Macs in a third-party (3P) deployment. A package older than the installed app leaves that app unchanged, and an app from an earlier `.pkg` still makes macOS ask standard users for an administrator's password before updates. An administrator therefore waits until the `.pkg` download link, `https://claude.ai/api/desktop/darwin/universal/pkg/latest/redirect`, serves a version that is no older than the Mac's app and is also 7.37095.0 or later.